A warehouse restocking agent has become sluggish, and its developer suspects that one of its inventory integrations is slow or keeps erroring. His plan is to wrap every call in a timer and tally the errors by hand.

The Claude Console already reports these figures for Claude Managed Agents sessions (beta on the Claude API and Claude Platform on AWS). In the session viewer, available to Developers and Admins, the Inspector side panel has a **Tools** tab. It lists the tools that the session's agents are configured with and gives call counts, failures and median duration.

He opens the slow run from `platform.claude.com/sessions`, chooses **Tools**, and looks for a high failure count or a long median duration. Selecting that tool shows its individual calls, and from there he can jump to one in the transcript to read its inputs and result.